Bertrand's build servers have no route to outside download hosts. His workaround so far is to fetch the Claude Code executable on his laptop and drop it into the image folder unchecked.

The container image for the Claude apps gateway calls for a firmer sequence. After downloading the `claude` binary, Bertrand verifies it against the release's `manifest.json`, which is GPG-signed. He then makes it executable:

```bash
chmod +x claude
```

Next he copies the file into the build context.

For builds that can't reach the release host, the answer is to mirror the Claude Code release into the internal registry and let the build servers pull from there. Bertrand should also pin the version that his fleet runs, so the Claude apps gateway image is built from a specific release number.